**Q: I'm writing my first Dockerfile for a Zoom meeting bot and have no idea which system packages the Linux Meeting SDK wants. Is there a list I can start from?**

Yes. The Zoom plugin's `meeting-sdk/linux` skill, in the anthropics/knowledge-work-plugins repository, lists development dependencies for the Zoom Meeting SDK for Linux on two distributions. Ubuntu installs them with `apt-get`, and CentOS uses `yum` with its own package names:

```bash
# Ubuntu
apt-get install -y build-essential cmake \
    libx11-xcb1 libxcb-xfixes0 libxcb-shape0 libxcb-shm0 \
    libxcb-randr0 libxcb-image0 libxcb-keysyms1 libxcb-xtest0 \
    libglib2.0-dev libcurl4-openssl-dev pulseaudio

# CentOS
yum install -y cmake gcc gcc-c++ \
    libxcb-devel xcb-util-image xcb-util-keysyms \
    glib2-devel libcurl-devel pulseaudio
```

Both lists include cmake, GLib development files, curl development files and `pulseaudio`. For the compiler, Ubuntu uses `build-essential`, while CentOS installs `gcc` and `gcc-c++` separately.